**Can two engineers work on the same memory store?**

Not with ordinary roles on a self-hosted Claude Managed Agents server. A memory store, like an agent, skill, session, or vault, is visible to its creator, to `admin`, and to the server API key, and no sharing with a caller or group is possible. The second engineer finds it missing from lists, and its ID looks unknown. The same holds for anything created with the server API key before single sign-on. These limits apply to both the `developer` and `user` roles.